A vendor of help-desk software deploys its product in whichever cloud each customer prefers. The ticket-sorting feature depends on Claude returning data in a fixed shape, and the lead engineer needs to know whether that capability is available, and past beta, everywhere the product ships.

The capability is structured outputs, which makes Claude's response follow a JSON schema sent with the request. Its status is stable on each of these platforms:

- Claude API
- Amazon Bedrock
- Amazon Bedrock (bedrock-runtime)
- Claude Platform on AWS
- Claude Models on Google Cloud (Anthropic managed)
- Claude Models on Google Cloud (Google managed)
- Microsoft Foundry

Customers on AWS, Google Cloud or Microsoft Foundry can therefore all be served by a design based on structured outputs. The engineer pairs it with a model that supports the feature, for example `claude-sonnet-5-6`.